# Where Cowork (local mode) keeps its data

Cowork (local mode) is Cowork running as a local session in Claude Desktop. It stores task data on each member's computer, and the organization is responsible for securing and deleting that data. For a Claude Enterprise organization with the HIPAA configuration applied, Claude Desktop deletes some of it automatically and leaves the rest in place.

Most of the data sits in the Claude Desktop data folder. On macOS the folder is `~/Library/Application Support/Claude`. Windows has two candidates: `%APPDATA%\Claude`, or `%LOCALAPPDATA%\Packages\Claude_pzs8sxrjxfjjc\LocalCache\Roaming\Claude` for the installer downloaded from Anthropic. An administrator checks both for a folder named `local-agent-mode-sessions`.

Inside `local-agent-mode-sessions`, every Cowork task has a folder of its own with the transcript, uploaded files, and outputs. Under the HIPAA configuration, Claude Desktop removes a task folder once the task has been inactive for longer than `cleanupPeriodDays`, a Claude Code setting counted in days. The one exception is task folders for background sessions that Dispatch created, which remain until someone deletes them.

Two other parts of the data folder are never deleted automatically, even under the HIPAA configuration. The first is everything else in `local-agent-mode-sessions`, which is data that Cowork carries from one task to the next, such as memory and plugins. The second is `vm_bundles`, which holds the disk images of the virtual machine where Cowork runs shell commands. These locations aren't a complete list of what the Claude Desktop data folder contains.